An LLM gateway placed in front of Claude Code forwards model requests to the provider and gives the organization one place to manage five things:

- **Credentials**: the provider key stays server-side.
- **Usage tracking**: usage is attributed by developer or team.
- **Cost controls**: budgets and rate limits are enforced centrally.
- **Audit logging**: every model request is logged for compliance.
- **Provider switching**: the provider changes in gateway configuration.

Switching without reconfiguring developer machines depends on the gateway exposing a single Anthropic-format endpoint regardless of upstream.